**Postmortem: the savings that never arrived**

*What happened.* Our reporting service streams responses from the Claude API with thinking, the reasoning that Claude does ahead of its answer. To cut spending, we changed the thinking `display` value to `"omitted"` and forecast a lower bill. Users noticed that answers started appearing sooner. The charge for thinking did not drop.

*Wrong assumption 1: hidden thinking is free.* The full thinking is billed under every `display` value. What `"omitted"` changes is the stream: the API sends no thinking text in front of the answer, which lets the answer start earlier. That explains both the quicker start and the missing savings.

*Wrong assumption 2: the visible text was what we had been paying for.* We had sized the forecast by measuring the text in thinking blocks. That text is a summary. A separate model produces it from Claude's full thinking and retains the key ideas, while the bill follows the full thinking. One engineer proposed switching `display` to a value that would expose the raw thinking for measurement. No such value exists. In the rare case where raw thinking is needed, the route is Anthropic sales at sales@anthropic.com.

*Wrong assumption 3: display and effort do similar jobs.* They don't. Effort is the setting that governs how many tokens Claude spends across the whole response, including how often it thinks and how deeply. `display` concerns what we are shown.

*Actions.* We kept `"omitted"` for the faster start, withdrew the savings forecast, and moved the discussion of token spend to effort.